How a Slack query should be phrased depends on whether the exact words are known. For specific, exact content, bare keywords fit best, as in `project X deadline`. For a fuzzy or conceptual search in which the precise keywords are unknown, a full natural language question works best, for example "What is the deadline for project X?" This choice between keyword search and natural language questions comes from the slack-search skill in the Slack plugin of the GitHub repository anthropics/knowledge-work-plugins, under the heading "Choose the Right Search Mode".